**Where fonts, hex codes and margins belong**

Fonts with their sizes and weights, hex codes with notes on when each color applies, margins, padding and hierarchy, and the intended mood, style and design principles are all details that keep a set of designs consistent. When working with Claude on brand assets, these typography, color, spacing and aesthetic decisions can be collected in one upload, the brand guidelines document.